**What parts of my tool definitions does Claude actually honor when they come from an OpenAI client? I need arguments validated against the schema.**

Claude's OpenAI SDK compatibility layer fully supports `name`, `description` and `parameters` in each `tools[n].function` entry. It ignores `strict`, so the JSON arguments Claude produces are not guaranteed to follow your schema. For strict schema validation, use structured outputs on the native Claude API. Moving the definitions to the older `functions` field gains nothing: `functions[n]` entries behave the same way, with those three fields supported and `strict` ignored. OpenAI has also deprecated `functions` and recommends `tools`, so keep your definitions where they are.